**Stages as gates: the strategy behind Anthropic's SDLC security**

A software development lifecycle (SDLC) is the series of stages, such as plan, code and test, through which software is built. Anthropic Deputy CISO Jason Clinton described his company's version on July 21, 2026, in "How Anthropic secures its AI-native software development lifecycle," a piece that draws its security design ideas from Anthropic's Zero Trust for Agents framework and is meant to be combined with it.

Clinton calls the lifecycle compressed. Prototypes and internal adoption (dogfooding) drive it more than lengthy planning cycles do, and the frontend, backend and design roles are blurred. Humans remain in the loop for reviews and approvals, which agentic loops also drive. Still, the names and purposes of the stages would look familiar to a developer from a traditional organization, and Anthropic uses them as natural security gates.

Four overarching strategies were deployed without significantly throttling development velocity. The first shifts security left, meaning earlier, and integrates it fully with the code development stage. The second contains the blast radius, the extent of harm a failure can reach, through hard access and identity boundaries. The third combines automated deterministic and agentic reviews before and after production. The fourth inserts humans at the points of highest leverage.

Containment shows up at the coding stage, where Anthropic sets hard identity boundaries and has developers code on remote virtual machines. Clinton found the move relatively painless, with more control and visibility than laptops alone. Agent traffic there is egress-allowlisted, so an injected instruction cannot reach arbitrary internet destinations and exfiltration paths shrink to a small set of monitored services. A softer coding-stage measure sits beside it: nudges at pull-request time push internal non-technical teams toward Anthropic's low-code app-hosting platform, avoiding the shadow IT that had traditionally plagued security teams.